**When a coordinated workflow goes wrong**

If one phase of a workflow fails, the coordinating agent should try again, then report the failure and stop. Should a dependency be missing, the agent asks the user for it. When time runs out, it reports how much was completed. These three rules are the edge cases written into Pattern 4, Orchestration Agents, in `system-prompt-design.md`, a reference file in the agent-development skill of the plugin-dev plugin (anthropics/claude-plugins-official).